**Q: The decoded Claude Code session token has `account_email`, `account_uuid` and `organization_uuid` right at the top level. Those look like the easiest fields to build on. Any reason not to?**

Yes: those three flat claims are backward-compatibility duplicates that may be removed. For session tokens in Claude Code self-hosted environments (public beta, Team and Enterprise plans), read identity from the `ccr:*` namespace claims, such as `ccr:org_id` and `ccr:account_id`, and from the `act` claim. `act` is an RFC 8693 delegation chain object, and its `act.sub` identifies the session's creator.

`account_email` gives you nothing extra, because it duplicates `act.email` and is absent whenever `act.email` is. Tokens can also carry additional claims, so have your service ignore claims it doesn't recognize.